"Invalid signature" is a common Zoom Meeting SDK failure mode, and the Meeting SDK Signature Playbook in the partner-built Zoom plugin for Claude lists four causes for it:

- a wrong secret
- a wrong format for `mn`, the meeting number field
- an expired `exp` or `tokenExp`
- generating the signature for role=1 (start as host) but joining, or vice versa